Players of a text adventure game complain that the innkeeper character, powered by the Claude API, takes too long to answer. The developer has added a "thinking..." animation to hide the wait and has been timing replies informally with a phone stopwatch.

Claude Platform has a page for this symptom, Reduce Latency. Latency is the delay in getting a response, and the page documents both the ways to reduce it and how to measure it:

```bash
curl https://platform.claude.com/docs/en/test-and-evaluate/strengthen-guardrails/reduce-latency.md
```

The command returns Markdown because the URL ends in `.md`. The developer can replace the stopwatch with the measurement approach that the page describes, record the innkeeper's current figures, and then work through each listed technique. If switching models is under consideration, comparative latency for all Claude models appears separately on the Models Overview page.